Margin analysis is Step 7 of the workflow in the earnings-analysis skill, which ships in the earnings-reviewer plugin of Anthropic's financial-services repository. The step analyzes profitability by asking whether gross margin went up or down and why, then asking the same of operating margin. It identifies the key drivers, listed as pricing, mix, costs and leverage, and finishes with the outlook going forward.